**Q: As I understand Anthropic's AI-native SDLC playbook, Claude itself watches the production metrics and decides when something looks wrong. Is that how the loop works?**

No. In the playbook's closing-the-loop play, detection stays deterministic. A script checks the metric against control bands, which are statistical thresholds around a rolling baseline, and Claude is invoked only after a band is breached. The tier of the breach sets what Claude may do.

Several controls surround that invocation. Tier boundaries are enforced from version-controlled config, while permissions and managed settings deny production access. Invocations, findings and triage decisions are each logged with a timestamp. A service owner triages and approves findings, any resulting change goes through the normal PR review gate, and the runbooks the agent may trigger were approved in advance.